Free-form labels suit a robotics lab, where each Claude project is marked with a prototype's nickname. An intern's script registers every nickname before using it and fails at that step. A researcher who skips registration succeeds for months, until one old nickname is refused.

The lab uses project tags (beta, through the Admin API) with a tag key that takes any value, and each person hit a `400` error particular to that kind of key. The intern got `tag_key_not_list`: the values of such a key can't be listed or added to, so the script should set the value on the project without adding it. The researcher got `tag_value_archived`: the key accepts any value, but this one is archived on the list that the key keeps. He has to use another value. Both codes appear in `error.details.error_code`.